An on-call engineer types "find out why checkout is slow" into an incident assistant running on Claude Fable 5.2. The assistant starts querying logs at once, with no word on its plan, then continues through many lookups in near silence. The developer is considering a hard-coded "Working on it" banner.

Prompting addresses both gaps. Claude Fable 5.2 sometimes writes few progress updates during long runs of tool calls (its requests to functions such as the log search). It might also make its first tool call without saying what it's about to do. The advice for this model is to ask for two things: an opening line and regular updates. In this app, that could read:

```text
Before your first tool call, say in one line what you are about to do. Then give regular updates as you work.
```

More detail appears under "Keep users informed during long turns" in the Claude Fable 5.2 prompting guide.